Agents at a company selling home networking gear keep five browser tabs open: router manuals, firmware notes, compatibility tables, warranty terms and an internal wiki. A customer asking whether an older access point works with a new mesh system waits while the agent reads through all of them.

That delay signals a need for quick information synthesis, one of the indicators for automating part of customer support with Claude. Claude can quickly retrieve, process and combine information from vast knowledge bases, whereas human agents might need time to research or to consult several sources. A developer building this chatbot on Claude Platform has to make sure the needed material reaches Claude's context, the text Claude can see while answering. That might call for a RAG (retrieval-augmented generation) integration, which looks up relevant material and supplies it to Claude.